**Q: Got a 400 after tweaking my system prompt in a Claude chat that uses thinking. Bug?**

Prefix checks on thinking blocks are a possible cause. On the Claude API, editing the system prompt while sending an earlier thinking block back can return a 400 error on Claude Fable 5.1, Claude Opus 5.5, Claude Sonnet 5.5, and Claude Haiku 5.5. You may have seen such edits succeed: in Anthropic's October 2026 cache-cost tests, the requests left `prefix_mismatch_behavior` unset, the API let the failing thinking blocks through, and the edits were accepted. That result is no guarantee for your requests. Even when accepted, the edit rewrote the entire 101,000-token prompt cache in those tests.